Sessions on an SSH host might fail to start after computers moved to Claude Desktop v20.3155.1 (2026-12-24) if the host's Claude Code was installed by an administrator or came from the organization's own mirror and the new version was missing. The version to add ahead of the update was Claude Code 2.1.358. That release left the SSH helper unchanged from the one in 19.39161.1.